**Q: Odd one. My new TypeScript service gets `expires_at: null` on Claude Files API uploads, but our older service doesn't get that field at all for similar files. Is one of them broken?**

Both results are expected if the older service still sends the `files-api-2025-04-14` beta header. The `expires_at` field holds a file's expiry time, and its handling for files with no expiry depends on that header.

Through `client.files` with no beta header (SDK 0.119.0 or later), `expires_at` is `null` when the file has no expiry. Requests that carry `files-api-2025-04-14` get `expires_at` back only when an expiry was set. The Files API is out of beta, so move the older service off the header and treat `null` as "no expiry".